A genealogy startup has a family-tree site on NextAuth.js v4 and a document-upload service on `openid-client` v5. Both expect RS256 and both turn away people who log in with Claude, so the lead developer expects to hunt down two unrelated options.

The option has one name in both libraries: `id_token_signed_response_alg`. Sign in with Claude (beta) signs ID tokens with ES256 unless the app was switched to RS256 in the Claude Console, so the value to set is `ES256`. Only the location differs.

With `openid-client` v5, it belongs in the client's metadata:

```js
{ id_token_signed_response_alg: "ES256" }
```

With NextAuth.js v4, it belongs in the provider's `client` option:

```js
client: { id_token_signed_response_alg: "ES256" }
```

Either setting changes what the library accepts and leaves Anthropic's signing as it was.